**Q: I keep forgetting to call `$.ui.invalidate` in my Claude Code mod, and my variables reset whenever I edit the file. Any better option?**

Move those values into `$.state`. It holds values for the length of a session (`/clear`, `/resume` and `/branch` reset them), and it is reactive. When a `ui.render` hook, the function that returns what to draw in a pane or another render site, reads a `$.state` value, it subscribes to that value. Every later write makes Claude Code draw that site again, with no `$.ui.invalidate` call from you.

It also fixes your second problem. A module-level variable is lost when the module reloads, such as after an edit during development, but a `$.state` value survives the reload.